Seconds after flipping screening off, a developer at a bookstore chain still sees new entries arriving in the server log and suspects the toggle didn't take. It did. Inference hooks, the Claude Enterprise feature that sends checks to an organization's AI security server for allow or deny verdicts, applies changes with a short delay.

Turning **Enforce verdicts** on or off needs about a minute to reach every Anthropic server. The same delay holds for **Validate tool calls** and for any switch or value that controls what is checked, such as **Check files** (beta) or **Largest file size (MB)**. Requests already in flight when **Enforce verdicts** changes complete under the old setting.

The developer should wait about a minute after a change before testing it, and leave the server running through that period when turning checks off.